Whoever builds a pipeline behind an OTLP endpoint that takes in Claude API spans should plan for two opposite faults: some spans show up repeatedly, and some never show up. Repeats can be dropped by matching on trace ID and span ID. Gaps can't be repaired from the API side, because a span lost on the way can't be sent a second time. In the Claude API's OpenTelemetry export, these behaviors are named at-least-once delivery and best-effort delivery.